**Routing guide: who acts on which failure in self-hosted Claude Managed Agents**

Teams that run self-hosted Claude Managed Agents often split the work among several people. This guide sends each report to the person who can resolve it.

**The client developer** takes `web_fetch` errors that read `url_not_in_prior_context`. The tool accepts URLs from certain sources only, so the client has to include the address in a user message.

**The agent's author** takes a `400` refusal whose message ends by naming a disallowed domain or a maximum content size. The agent asks for more than the server's limits on what agents can read permit, and it needs updating. If the ending is a phrase like `web_search is turned off`, there is a choice: the author adds `"enabled": false` to that tool's entry in the agent, or whoever runs the server turns on web tools.

**The creator of a scheduled deployment** (a schedule that starts sessions) takes it when its state is paused. The server pauses one when an environment, a vault or something else that it uses is archived or missing, and also when an MCP server host is blocked. The creator corrects the error and unpauses it.

**Whoever needs the schedule** takes an archived scheduled deployment. The server archives it because its agent was archived, and the fix is to create another scheduled deployment with an active agent.

**The server operator** takes a schedule whose runs list no error although sessions aren't starting. Two causes are worth checking. Servers that were busy or down lead to late and skipped runs. A server that uses your own authorization service doesn't run schedules at all.